**My understanding is that plugins in Anthropic's knowledge-work-plugins repository aren't written around particular vendors. Have I got that right?**

Yes. The CONNECTORS.md file of the repository's finance plugin calls the plugins "tool-agnostic". It explains that they describe workflows in terms of categories, such as data warehouse, chat and project tracker, rather than in terms of specific products. In the plugin files, a category appears as a placeholder of the form `~~category`. The finance plugin, for example, uses `~~chat` where a workflow involves a chat tool, and that placeholder stands for whichever chat tool the user connects, whether Slack or Microsoft Teams. Product names do appear in the plugin's list of connectors, but the workflows themselves are expressed by category.